**Where does the definitive 0.x to 1.x change list for the `anthropic` Python package live?**

It's the `MIGRATION.md` file in the Anthropic Python SDK's own repository. That file is the authoritative record of what differs between 0.x and 1.x, so fetch it before you start editing if you have a way to reach it.

Other upgrade guides can be handy as step-by-step companions, but they rank below it. If one of them tells you to handle a call site one way and `MIGRATION.md` describes something different, go with `MIGRATION.md`. Record the disagreement in your upgrade notes as well, so whoever reviews the change can see why the code departs from the other guide.